During a weekend hackathon, a computer science student wants to learn how a text-message feature would be built with Twilio. She has two practical questions before adding any helper to her setup. Will she have to log in first, and could asking about sending a message end up actually sending one?

The Twilio plugin for Claude answers both in a single line of its marketplace listing: "No sign-in needed, and it only reads documentation." She can use it without signing in. Because reading documentation is all the plugin does, a question about sending SMS leads to reference material and no message goes out through the plugin.

What she gets is Twilio's docs and API specs inside Claude and Claude Code. She selects "Add to Claude" on the listing, asks how to send SMS, and Claude finds the right API, parameters and code samples.